# Incident review: a second AWS region rejected every Claude Opus 5.6 call

**What happened.** A team ran Claude Opus 5.6 on Amazon Bedrock's `bedrock-runtime` endpoint in one AWS region without trouble. After the same code was deployed in a second region, Bedrock rejected its requests to that model.

**Background.** Claude Opus 5.6 is a Covered Model, and Covered Models require 30-day data retention unless the customer qualifies for zero data retention. Neither Anthropic nor AWS had confirmed this account for zero data retention. In that state, Claude Opus 5.6 runs only under a data retention mode that keeps prompts and responses, `aws_review` being one example.

**Why the first region worked.** A colleague had switched data retention on there earlier in order to use Claude Fable. The setting covers the whole AWS account in each region where it is set, so Claude Opus 5.6 ran under it, and its prompts and responses were retained as well. A project can carry a setting of its own, but this one didn't.

**Why the second region failed.** Retention had never been turned on there. When retention is off and the account has no zero data retention confirmation, Amazon Bedrock rejects requests to Claude Opus 5.6.

**Fix.** The team opened the Claude Opus 5.6 card in AWS's Anthropic model cards and followed its steps for turning on 30-day retention. The same card let them check the model's inference profile IDs and the regions in which each ID works. A card can also show regions that accept the base model ID with no prefix.

**Note for other teams.** This team had no zero data retention requirement. A team that has one should remain on Claude Opus 5.5 until its AWS or Anthropic account team confirms the account.